During a trial, an IT administrator at a construction company changed which identity his scheduling agent runs as. The trial is over, and he wants the default back without recreating the agent.

That setting is `execution_identity`, the execution principal for runs of an agent in Claude Managed Agents. It is a body parameter of the beta Update Agent endpoint, `POST /v1/agents/{agent_id}`. Two values restore the default: null, or an object with the type `service_account`.

```json
{
  "execution_identity": {"type": "service_account"}
}
```

Simply dropping the field from his next update would not undo the trial, because omitting `execution_identity` preserves the current value. The parameter is a full replacement, so any value he sends takes the place of the existing one completely and is not merged with it.